**I pictured Claude's prompt cache saving a checkpoint after every block on its way to my marker. With eight blocks and `cache_control` on the eighth, do I end up with eight entries?**

You end up with one. In Claude prompt caching, a write happens only at a breakpoint, which is a block carrying `cache_control`. Marking block 8 produces exactly one cache entry: a hash of the prefix that ends at block 8. That breakpoint stores nothing for positions 1 through 7. So a later request that shares only your first five blocks has nothing to match, unless some earlier request had a breakpoint in that range. If you want an entry at block 5, mark block 5 too; a request can define up to 4 breakpoints.